Cross-account access is possible when Claude uses an AWS role through Claude Tag's federated agent access: if the role's permissions policy permits a request and the target resource's policy does too, Claude can reach that resource even in someone else's AWS account. For S3, one option is to allow just the bucket's own host, like `example-reports.s3.us-west-2.amazonaws.com`. More generally, the role stays within your organization when its policy names your own resources or includes the condition `aws:ResourceOrgID`.